**Measuring the return on Claude Code in a development organization**

A development organization that has adopted Claude Code may want to know what it costs, how productive its developers are, and what return the investment brings. A walkthrough of that work, from telemetry setup through cost measurement and productivity tracking to the return-on-investment calculation, is published on GitHub. It is titled the Claude Code ROI Measurement Guide, and it lives in the repository anthropics/claude-code-monitoring-guide.